**Interrupting an agent in Claude Managed Agents**

User events in a Managed Agents session normally wait their turn in a server-side queue. The `user.interrupt` event is handled differently: it moves in front of any pending user messages and drives the session to `idle`. Applications send it when a user says "stop", "cancel" or "nevermind". In TypeScript, through the SDK's beta sessions API:

```ts
await client.beta.sessions.events.send(sessionId, {
  events: [{ type: 'user.interrupt' }],
});
```

The agent halts partway through its task. The interrupt is never shown to it as a message, so it receives no explanation. A client that wants different work done sends a follow-up `user` event describing it.

The end of an interrupted turn looks ordinary. Its `stop_reason` is `end_turn`, exactly what a naturally completed turn reports, and no stop reason is reserved for interruption. A drain loop, meaning code that reads events until the session goes idle, cannot tell the two cases apart from that field. It has to remember that it sent the interrupt.

Outcomes leave an additional trace. An outcome is a rubric-graded iterate loop started with `user.define_outcome`. When one is active, the interrupt marks `span.outcome_evaluation_end.result: "interrupted"`.

A session paused at its budget is the exception. There the server accepts the interrupt and ignores it, so neither the session nor the outcome changes.